The connect route, in the Model Context Protocol (MCP) 2026-07-28 specification's non-normative example of third-party authorization, is a page on the MCP server itself, reached through the URL mode elicitation link `https://mcp.example.com/connect?...`. When the browser loads it, the server confirms two things: that the user is logged into the MCP server or the MCP authorization server, and that the user for whom the elicitation was created matches the session user. Only after both checks does the server redirect the browser to the third-party authorization endpoint.